How can a scientist get AI help on sensitive data while keeping the data unshared? How should a request be phrased so that the answer exposes its code, its assumptions and its sources for checking? And once a whole workflow has been delegated, how is the outcome tested for trustworthiness? These three skills are the stated outcomes of Claude Academy's course AI Fluency for Scientists (beta).